A daily Claude Code scorecard might show lines added against lines removed, the number of sessions, and counts of commits and pull requests. It could also compare how often Write actions are accepted with the rates for Edit, MultiEdit and NotebookEdit, then list tokens per Claude model beside costs labeled as estimated. Every one of these figures is reported by the Claude Code Analytics API, part of Anthropic's Admin API.